# Worked Example: Applying brief-section-drafter to a Crowded Argument

This hypothetical follows the instructions in brief-section-drafter, a skill in the litigation-legal plugin of Anthropic's claude-for-legal repository that guides Claude through a first draft of a brief section.

**The request.** An associate asks for argument II of a written brief in a contract dispute. The outline says that the claim was brought too late and that the contract did not impose the duty alleged.

**Decision 1: how many sections?** The outline has one heading, but timing and contract meaning are separate points, each with its own rule. The skill allows one argument per section and says that material amounting to two arguments belongs in two sections. The draft therefore needs a section on timing and another on the contract's terms.

**Decision 2: which route on the contract point?** Suppose the point could rest on the wording of one clause or on the structure of the whole agreement. The skill does not decide strategy. When two ways of arguing an issue exist, it tells Claude to flag both so that the partner can choose. The drafting notes that precede the section have a line for open questions for the partner.

**Decision 3: which parentheticals stay?** A parenthetical is an explanatory note in parentheses after a citation. Suppose one merely repeats the sentence that the case is cited for, while another identifies similar contract language in the cited case. Under the skill's test, a parenthetical has to contribute something beyond the bare citation. The first is removed and the second is kept.